Some questions do not clearly ask about a decision, a status, a document, a person or a policy. For these, chat leads because it has the highest volume and is the most real-time, and email follows for formal communications. Cloud storage, the wiki or knowledge base and the task tracker come next, with CRM customer data last. This fallback weighting is the default priority of the source-management skill in Anthropic's Enterprise Search plugin.